A vendor's onboarding email tells an accounting firm's administrator that apps must be registered in advance before staff can sign in to its remote invoicing server.

That calls for **Bring your own client** in Claude Desktop on 3P (third-party). In a `managedMcpServers` entry it corresponds to `oauth.mode` of `byo`, and `mode` can be left out. The administrator registers the OAuth client and copies the client ID from the identity provider's app registration into `oauth.clientId`:

```json
{
  "name": "invoicing",
  "transport": "http",
  "url": "https://invoicing.example.com/mcp",
  "oauth": {
    "clientId": "<client-id>"
  }
}
```

The `clientSecret` and `authorizationServer` members are added only when the provider also requires the secret. The Admin Console stores only a Google Desktop-app secret in `clientSecret`; other secrets go through the `clientSecretHelper` script.